**Writing up our Claude API retention summary. Draft line: "With Legacy ZDR, Anthropic never keeps prompts or responses under any circumstances." OK?**

Change it, because the statement is too absolute. Under legacy zero data retention (Legacy ZDR), Anthropic does not store customer prompts or responses at rest after the API response is returned, except where needed to comply with law or combat misuse. Flagged content and legal holds are explicitly outside the arrangement. They fall under retention that applies regardless of which arrangement your organization has. A more accurate line would say that prompts and responses for eligible features are not stored at rest after the response is returned, with exceptions for flagged content and legal holds.